"Agents that remember," a Code with Claude workshop, has participants do two things in order. First they wire persistent memory, meaning memory that outlasts a single session, onto a Claude agent. Then they use Dreaming to batch-consolidate past transcripts into structured recall. The workshop description says that by the end of the 45 minutes, participants will have an agent that remembers across sessions and will know how to set this up for their own agents.